**Q: No Excel window open in my managed-agent session. Can Claude's Model Builder plugin still give me a spreadsheet?**

It can, through the `xlsx-author` skill. The Model Builder plugin is presented in the Claude marketplace as building financial models live in Excel, but `xlsx-author` takes a different route. It produces a .xlsx file on disk instead of driving a live Excel workbook. The skill's description calls this "headless", meaning that the file is written without an open application to work in. The skill is intended for managed-agent sessions with no open Office app, which is the situation you describe.